Say a project keeps two env files and a secrets config out of git, and every new Claude Code worktree (a fresh checkout in a separate directory) needs them. Write each as a pattern on its own line:

```text
.env
.env.local
config/secrets.json
```

Provided those files are gitignored, Claude Code copies them whenever it creates a worktree with git. Save the list in the project root under the name `.worktreeinclude`.